Arjun, a data engineer, has Python code that already obtains an OAuth access token from his company's analytics platform. He now wants an agent in the Python Claude Agent SDK to call that platform's MCP (Model Context Protocol) server, and he isn't sure where the token belongs.

It goes in the server's `headers` inside `ClaudeAgentOptions`. The SDK runs no interactive OAuth flow of its own, so the application obtains the token first:

```python
# Implement get_access_token_from_oauth_flow for your OAuth provider.
access_token = await get_access_token_from_oauth_flow()

options = ClaudeAgentOptions(
    mcp_servers={
        "oauth-api": {
            "type": "http",
            "url": "https://api.example.com/mcp",
            "headers": {"Authorization": f"Bearer {access_token}"},
        }
    },
    allowed_tools=["mcp__oauth-api__*"],
)
```

Arjun implements `get_access_token_from_oauth_flow` for his provider and substitutes the real server URL. The `mcp__oauth-api__*` entry in `allowed_tools` permits every tool from the server he named `oauth-api`.